Does the retention window in force still equal the one in your documented baseline, and is content redaction still set as recorded? Questions like these, along with the same ones about session-duration controls, single sign-on enforcement and the IP allowlist, can be settled without opening the Console as an administrator. Fetch the enforced values for the linked organization and compare them with the baseline. In Anthropic's Compliance API, the call that supplies those values is the effective organization settings endpoint, `GET /v1/compliance/organizations/{org_uuid}/settings`.